The error `resumption_request_changed` in Resumable Messages (beta, Claude API) has two easily missed triggers on a resuming request, the request that continues a stopped turn. The first is key order: the error can be returned when the JSON keys in `tools` or `output_config` are reordered, which some JSON libraries and databases do. The second is a change to a field such as `thinking.block_binding` that alters the blocks Claude sees. That second trigger applies when the resumption token is from a stop at `max_tokens` or the server timeout.